Tool Configuration is a group in the Quality Checklist of the Python MCP guide in Anthropic's mcp-builder skill. It requires every tool to supply both `name` and `annotations` in its decorator, `@mcp.tool`, which is how FastMCP in the MCP Python SDK registers a tool. It further requires four annotations to be set correctly: `readOnlyHint`, `destructiveHint`, `idempotentHint` and `openWorldHint`. The guide's registration pattern is:

```python
@mcp.tool(name="tool_name", annotations={...})
async def tool_function(params: InputModel) -> str:
    # Implementation
    pass
```